Operating effectiveness, in the `audit-support` skill of Anthropic's finance plugin, is the question of whether a control actually operated as designed throughout the testing period. For SOX 404 purposes it is evaluated through testing, by inspection, observation, re-performance and inquiry. The skill sets two conditions: sample sizes must be sufficient to support a conclusion, and the testing must cover the full period of reliance.